The `scripts/` directory is an optional part of a skill in Anthropic's financial services plugins for Claude, which are file-based. A skill can keep executable scripts there, written in Python, JavaScript, or Bash. Even though skills may contain such scripts, you can still customize a plugin without writing code or setting up infrastructure.